**Sequencing question for bring-your-own-key on Claude Platform: do we begin on the Anthropic side and get a key to import into our cloud, or the other way around?**

Begin in your cloud. A customer-managed encryption key (CMEK) is one that you create yourself in AWS KMS, Google Cloud KMS, or Azure Key Vault. The Admin API's create call comes afterward: the "external key" it produces points Claude Platform at the key you already made.

While following your provider's setup steps, keep the values they tell you to copy, because the call's `provider_config` needs them. For AWS that's the key ARN. For Google Cloud it's the full key resource name. For Azure it's the vault URI, the key name, and the vault's tenant ID.